Blocked connections to Anthropic or to third parties like GitHub can show up in egress monitoring when Claude Code runs on a network where the organization's LLM gateway proxy is the only permitted outbound destination. The gateway handles requests to the model, but Claude Code also checks versions, sends telemetry, and requests release notes without going through it, and those calls fail under such a rule. These requests are Claude Code's nonessential background traffic.